**Q: I've worked with big-state Medicaid manuals for years but never Hawaii or New Hampshire. What limits should I expect from their published manuals?**

The state Medicaid scrape checklist (`STATES.md`) in the anthropics/healthcare fraud-detection skill records a caveat for each. Hawaii's Med-QUEST FFS (fee-for-service) Provider Manual has 21 per-chapter PDFs, named `PMChp##.pdf`, on one flat index. The checklist calls that manual residual because Hawaii is mostly a managed-care state. New Hampshire's MMIS portal offers Volume I plus 30 Volume II PDFs organized by provider type, but it has no standalone Physician, DME (durable medical equipment) or Pharmacy manual. Both sites returned 200 to curl and required no login.